**Q: If an admin switches which cloud account our Claude Desktop apps use, does the Compliance API show the new account?**

It shows which setting changed, but not the value. When an administrator creates or replaces the organization's Claude Desktop deployment configuration, `GET /v1/compliance/activities` records a `claude_desktop_deployment_configuration_updated` activity. Its optional `identity_settings_changed` field is an array of strings. Each string is the setting path of a non-URL setting that decides whose provider, project, account, tenant or client members' desktop apps use, and whose value the update added, changed or removed. The values themselves are never included. An abridged record:

```json
{
  "type": "claude_desktop_deployment_configuration_updated",
  "identity_settings_changed": ["inference.provider"]
}
```